**Forwarded at once, and no answer came back**

A coding agent keeps calling your other tools while tests run as an async call (`status: "running"`) on the Claude Messages API. The user asks a question, you attach it to the next batch of tool results, and no reply shows up. That outcome is common at this point in a conversation, because Anthropic's recommended reply text has no place to go. If the question can be delayed, save it for a response that ends the turn or whose only call is the `wait` tool, whose answer can carry that text.